A wholesale manager shares a private price catalog with a set group of dealers. Two dealers have left and one has joined, and he needs the catalog's audience to reflect that.

The Flipsnack connector for Claude controls who can read a private collection through its list of allowed readers, and it offers two operations on that list: viewing it and replacing it. Its tools include `collection_get_permissions` and `collection_set_permissions`.

Since the change is a replacement of the list, the manager starts by asking Claude to show the current readers. He then supplies the list he wants in its place, with the continuing dealers and the new one on it. Replacing reader permissions is marked as destructive, so Claude asks him before running it, which gives him a moment to check the names.